**Q: We connected our Slack Enterprise Grid, yet listing channels for one workspace gives 404. I thought that meant we don't own it?**

You might own it anyway. In the Claude Tag API (beta, Claude Enterprise only), a workspace that you own only through a Grid may not be set up yet, meaning Claude Tag holds no settings record for it. Until it's set up, you get `404` when you:

- filter List Slack Workspaces by Slack's own ID for it
- list its channels
- look up a channel in it that isn't set up

Setting up a channel there still works. Call Set Up Slack Channel with Slack's own workspace and channel IDs, and the workspace is also set up, with no settings.